Keeping agent and environment definitions in a repository, as version-controlled files, is preferred over creating them from application code in Claude Managed Agents. Creation through the Python SDK is the path for cases where provisioning must happen programmatically, and even then the agent create call sits in setup rather than in the request path for production. The files are synced by a command of Anthropic's `ant` CLI: `ant apply`.